A logistics company runs its freight-routing agents on its own hardware, and one engineer logs in every morning to look for trouble. She wants the bad news to arrive in an inbox instead.

Self-hosted Claude Managed Agents covers this with risk detection, which emails you when a daily check finds new high-risk sessions and when it pauses an agent. Seven server settings control that email:

| Setting | Environment variable |
| --- | --- |
| `mail.host` | `CMA_MAIL__HOST` |
| `mail.port` | `CMA_MAIL__PORT` |
| `mail.from` | `CMA_MAIL__FROM` |
| `mail.recipients` | `CMA_MAIL__RECIPIENTS` |
| `mail.username` | `CMA_MAIL__USERNAME` |
| `mail.password` | `CMA_MAIL__PASSWORD` |
| `console.url` | `CMA_CONSOLE__URL` |

Six of them describe the SMTP connection, sender and audience. The seventh, `console.url`, is the address that alerts link to. She configures email once, on the server, before turning on risk detection. Access to the self-hosted product is requested through the Anthropic account team.